**Q: My runner logs a warning when the number of cases it loads doesn't match what we agreed on, then carries on. Good enough?**

No, make it halt. In a hill-climbing loop on a Claude-powered app, a dry run that resolves a different case count than the approved plan is a stop, not a warning.

Before each full eval pass, have the runner print the scope it actually resolved:

```
case count × reps × model × estimated cost
```

Hold that line up against the plan that was signed off. If the plan called for 80 cases and the dry run shows 64, the pass does not start.